A founder running a scheduling app for dental clinics has years of records on how customers use the product but no plan for learning from them. Anthropic's guide "The Founder's Playbook: Building an AI-Native Startup" offers an exercise for this in its Scale stage chapter. The founder feeds Claude a summary of the product's interaction data, covering three things: what has been collected, how long it has been collected, and what is known about how users engage with the product over time. The founder then asks Claude to identify the three highest-signal behavioral patterns in that data and to design a feedback loop that turns each one into a systematic model improvement. The guide's reasoning is that value compounds: each improvement makes the product more useful, which drives more usage, which creates more feedback, which drives more improvement.